**Q: Suppose our research tool turns up almost nothing for a case the cease-and-desist letter needs. Does the ip-legal skill have Claude quietly fill the gap from the web?**

No. The cease-desist skill in the ip-legal plugin of Anthropic's claude-for-legal repository has a rule called "No silent supplement." When a configured research tool returns few or no results for an authority the draft needs, Claude is told to report what was found and stop. It is not to backfill from web search or model knowledge without asking.

Instead, Claude is to lay out the choices and let you decide among them: broaden the query, try a different tool, accept web search results with their tags attached, or leave the placeholder in the draft. Web search remains available, but only when you choose it.